**We use a recent frontier model, Claude Opus 5.5, for computer use. Aren't jailbreaks an older-model problem?**

No. Jailbreaks and prompt injection can affect computer use as they can any frontier AI system, so choosing Claude Opus 5.5 doesn't remove the need for safeguards. In computer use, the injected text can arrive through what Claude encounters while working: instructions may be embedded in a webpage or inside an image.

Apply the precautions given under Security considerations for the computer use tool. Keep reviewing and verifying Claude's actions and logs as well, and don't assign tasks involving sensitive user information without human oversight.